**Zoom Windows Meeting SDK: receiver 0 means the whole meeting, right?**

Right. In the C++ chat example from the Zoom plugin (partner-built, published in Anthropic's knowledge-work-plugins GitHub repository), a message to all participants uses `SetReceiver(0)`, where 0 stands for everyone. The example pairs that call with the message type `SDKChatMessageType_To_All`. Both are set on the `IChatMsgInfoBuilder`, the message builder returned by the chat controller's `GetChatMessageBuilder()`, and the message is then built with `Build()` and sent through `SendChatMsgTo`.

```cpp
builder->SetContent(message);
builder->SetReceiver(0);  // 0 = everyone
builder->SetMessageType(SDKChatMessageType_To_All);
```